Hana, a platform engineer at a logistics company, has been asked how the company's Model Context Protocol (MCP) server should exchange messages with its clients. She has been guessing from traffic logs and wants to study the options properly.

The relevant material sits in Claude Academy, in the "Transports and communication" part of the course "Model Context Protocol: Advanced Topics". That part has five lessons, listed in this order:

1. "JSON message types"
2. "The STDIO transport"
3. "The StreamableHTTP transport"
4. "StreamableHTTP in depth"
5. "State and the StreamableHTTP transport"

One lesson is about message types, one is about STDIO, and the remaining three concern StreamableHTTP. Hana starts with "JSON message types", then takes the lessons on both transports before answering her team. If questions about state come up, the fifth lesson is the one named for that topic.